A homeowner chatting with a kitchen renovation estimator types "Actually, make the counters granite" at a bad moment. Claude's latest Messages API response asked for the app's `measure_floorplan` tool, and it also holds an MCP connector call that has no result yet. The developer's habit is to attach new chat text to whatever message goes out next.

Here that isn't allowed. The estimator uses async tools, which let an application answer a slow call immediately and deliver the outcome later. As long as a server tool call, an MCP connector call, or a run of Claude's code (programmatic tool calling) remains unfinished, the `user` message can contain only `tool_result` blocks:

```json
{
  "role": "user",
  "content": [
    { "type": "tool_result", "tool_use_id": "toolu_01", "content": "Kitchen area: 14 square meters" }
  ]
}
```

The app queues the granite remark and sends it once a response arrives that leaves none of those three unfinished.